**Two Copy.ai Executives on Claude: A Comparison**

Anthropic's case study on Copy.ai, a go-to-market AI platform, quotes two of the company's leaders. Among their remarks are Co-founder Chris Lu's comments on the models and on security, and Chief Marketing Officer Kyle Coleman's comments on customer spending and the product's future.

| Speaker | Topic | What he said |
|---|---|---|
| Chris Lu | Model progress | Copy.ai was an early adopter, and "Each version of Claude has delivered more accuracy, speed, and task performance." |
| Chris Lu | Models in use | At the time of the case study, Copy.ai was using all Claude 3 models: Opus, Sonnet and Haiku. |
| Chris Lu | Security | Security and responsible AI "were first and foremost" in the choice of AI technology. |
| Kyle Coleman | Spending | Some customers who had spent $15,000 to $20,000 a month on content creation came to spend less than 20% of that. |
| Kyle Coleman | Future | A marketer could one day make a note in Copy.ai and have an AI assistant offer to draft content on those topics. |

Lu tied the security priority to the trust that clients show by putting their brand information into Copy.ai's systems, and he said Claude's features had consistently exceeded the company's expectations. Coleman's spending figure referred to money paid to writers, freelancers and agencies, and it applied to some customers rather than all. His AI assistant was a vision for the future. The case study paired it with the statement that Claude would continue as the foundation of Copy.ai's AI capabilities.